A Claude user looking for existing servers to connect, rather than building one, can look through a published collection at https://registry.modelcontextprotocol.io/. The entries there are servers for the Model Context Protocol (MCP), and browsing shows the ones that have been published to that site. This site is the MCP Registry. The usual caution for remote servers continues to apply: check authenticity first and connect only to trusted sources.